**No key of your own: which EFS steps drop out?**

Choosing not to manage a key shortens Enterprise Frontier Safeguards (EFS, beta) setup for a company serving Claude from Google Cloud. There is no Cloud KMS key ring or key to create, no access to grant to the EFS key service, and no `ekey_` ID to obtain. The buckets still have to be saved with Anthropic. In the Python SDK, the platform supplies the calling project's number and `storage`, and omits the customer-managed encryption key settings, named `cmek`:

```python
client.beta.organization.providers.google.projects.data_controls.update(
    project_number,
    storage={
        "type": "enabled",
        "buckets": {
            "us": {"project_number": "BUCKET_PROJECT_NUMBER", "bucket_name": "YOUR_BUCKET_US"},
        },
    },
)
```